"I can help you process Excel files" speaks in first person, and "You can use this to process Excel files" speaks in second person. Neither wording suits the short text by which Claude discovers an Agent Skill. That text gets injected into the system prompt, where an inconsistent point of view can lead to discovery problems. The third-person version, "Processes Excel files and generates reports", is the form to use, and the rule always applies to the `description` field in `SKILL.md`.